# Reference card: scopes for the Compliance API's Activity Feed and organization endpoints

A scope is a permission attached to an API key. When the key in `x-api-key` authenticates but holds none of the scopes an endpoint accepts, the Claude Compliance API responds with 403 Forbidden and `error.type` set to `permission_error`.

| Endpoints | Dedicated scope | Also accepted |
| --- | --- | --- |
| Activity Feed, `GET /v1/compliance/activities` | `read:compliance_activities` | `read:org_audit` |
| Organizations, roles, groups, effective settings, Security posture | `read:compliance_org_data` | `read:org_audit` |

The last column repeats because `read:org_audit` is a read-only audit scope that works on every Compliance API read endpoint.

## Labels in the message

| Label | Meaning |
| --- | --- |
| `Got:` | Scopes on the key that was sent |
| `Needed one of:` | Read endpoint; any single listed scope is enough |
| `Needed:` | Delete endpoint; this scope is mandatory |

These labels let you diagnose the gap from the response alone, with no visit to claude.ai or the Claude Console:

```text
Missing required scopes. Got: ['read:compliance_user_data'] Needed one of: ['read:compliance_org_data', 'read:org_audit']
```

## What each key type can do

* **Compliance Access Key (`sk-ant-api01-...`).** It fails on either row if the matching scope was left out at creation. Create a new key with that scope.
* **Console Admin API key (`sk-ant-admin01-...`).** It lacks the Activity Feed scope if it was created while the Compliance API was not enabled for the organization. A key from the Console's Admin keys page can never hold `read:compliance_org_data`, so reading organization metadata calls for a new Compliance Access Key with that scope selected.